An operations lead at a shipyard, Solveig, is cleaning up how one add-on is set to install in her Claude organization. She wants to see every current entry, change one and drop another from a Python script.

The Anthropic Python SDK exposes these entries as plugin installation settings, through the beta resource `client.beta.organization.plugins.installation_settings`. `list(plugin_id, **params)` calls GET /v1/organizations/plugins/{plugin_id}/installation_settings and returns `SyncPageCursor[BetaPluginInstallationSetting]`. A single setting is addressed by its `target`, at /v1/organizations/plugins/{plugin_id}/installation_settings/{target}. There, `update(target, *, plugin_id, **params)` sends POST and returns a `BetaPluginInstallationSetting`, and `remove(target, *, plugin_id)` sends DELETE and returns a `BetaDeletedPluginInstallationSetting`. For those two, `plugin_id` is keyword-only, whereas `list` takes it first. Here `client` is the SDK client.

```python
settings = client.beta.organization.plugins.installation_settings
page = settings.list(plugin_id, **list_params)
settings.update(target, plugin_id=plugin_id, **update_params)
settings.remove(target, plugin_id=plugin_id)
```